**I just found the Growthbook plugin and I'm honestly not sure what I'd even type. What kinds of things can I ask Claude to do with it?**

The Growthbook plugin's Claude marketplace listing offers four sample requests for working with GrowthBook, the open source feature flagging and experimentation platform:

1. Create a feature flag called `new-checkout` that defaults to `false`
2. Summarize my last 20 experiments
3. Create an A/B test comparing two checkout button colors - control with `#007bff` and variation with `#28a745`
4. Search the GrowthBook docs for how to set up a fact metric

Each one is written as an ordinary sentence addressed to Claude. Together they cover making a flag with a default value, reviewing past experiments, building a test with a control and a variation, and looking something up in the documentation.